Copied from an older project, the sandbox settings for a survey-analysis agent include a switch for downloading libraries, although this agent never installs any. A teammate asks whether leaving it on does harm.

The switch is `allow_package_managers` (Java and PHP: `allowPackageManagers`; C# and Go: `AllowPackageManagers`), one of three networking settings in a `limited` Claude Managed Agents (beta) cloud environment. Turning it on gives code in the sandbox access to the package manager hosts. Those hosts cover every repository and path on `github.com`, `gitlab.com` and `bitbucket.org`, where anyone can publish content and where sandbox code can upload files. Survey answers are text from outsiders, and a prompt injection in them could use any reachable host to copy files out.

The recommended value is `false`. The exception is an environment whose `packages` setting lists packages, which requires `true`. This agent lists none, so the team turns it off.